**Q: Am I right that the agent shortening a Clinical Trial Forecast report isn't allowed to look anything up or adjust the numbers?**

A: Yes. The `condense_part.md` prompt of Anthropic's Clinical Trial Forecast skill (repository anthropics/life-sciences) tells the condensing agent: "You have NO tools and must not add facts or change any number, parameter name, citation or figure reference you keep." The agent receives one part of the report as text and has to bring it under a word ceiling. It may remove material, merge it or turn prose into bullets. Any number, parameter name, citation or figure reference that stays in the shorter version must match the original, and no new fact may appear.